Suppose a freelance ad producer wants to open a draft image in his browser before signing off on it, and he would like a link that will still work later. The QuickDesign skill for Claude (anthropics/claude-plugins-community) sets a preference for which link goes into an approval message. It favors R2, `library.quickdesign.io` or `ext.quickdesign.io` URLs over temporary URLs from the image provider, such as `tempfile.aiquickdraw.com` or `fal.media`. According to the skill, the preferred URLs are stable, never expire and route via the QuickDesign CDN.

To find the better link, Claude looks at `storage_urls[0]` from the QuickDesign CLI, which carries the R2 URL once the storage upload has completed. Only when that upload has not finished yet does the skill fall back to the provider's URL.